Recording how a colleague communicates, what they handle and other details about them is the purpose of three headings in a profile:

```markdown
## Communication
## Context
## Notes
```

In the fictional sample for Todd Martinez, Communication includes "Prefers Slack DM" and Notes includes "Cubs fan, likes talking baseball". Above these headings the profile lists alternate names under "Also known as", then role, team and reporting line. This is the person template stored at `memory/people/{name}.md` in the memory-management skill, part of the productivity plugin in Anthropic's anthropics/knowledge-work-plugins repository.